# Code review walkthrough: checking what a Claude Code cloud session changed

Priya asked a Claude Code cloud session, which is a session running on cloud infrastructure, to rework a date parser. She opens claude.ai/code and finds the session in the sidebar, where sessions are listed for reviewing, sharing with teammates, archiving, or deleting.

**Opening the diff.** Claude has pushed its changes to a branch, so the **Changes** card in the panel beside the chat should show the lines added and removed. The panel is hidden, and her title bar shows neither **Activity panel** nor **Show session rail**, the two buttons that would reveal it. She opens the **⋯** menu in the title bar, selects **More > View options** (the entry can also be just **View options**), and picks **Show session rail**. The card reads `+42 -18`, and a click on those counts opens the diff view.

**Commenting.** On one line she leaves an inline comment: "Handle an empty string here." On another she questions a renamed function. She sends both comments to Claude along with her next message.

**Changing the baseline.** The diff starts out comparing the session's work with its base branch. Priya wants to see it against a colleague's branch, so she selects **Compare against** and chooses that branch. Any branch in the repository is allowed.

**An unfamiliar-looking file.** One fixture file normally passes through a `textconv` filter in her repository, and here it appears unfiltered. Claude Code computes this view from raw git blob content, which leaves out both `textconv` filters and diff drivers configured in the repository.

Once the work is finished, she archives the session from the sidebar.